Release freeze begins Friday at a company making e-bike firmware tools, and the owner wants no automated Claude runs from anyone. Messaging each member to cancel their jobs is slow, and some are away on networks that the company blocks.

The Claude Enterprise IP allowlist (beta), which limits access to listed IP ranges, doesn't do this job, because blocked users' cloud scheduled tasks keep starting runs. An owner can stop new runs for every member with one setting in claude.ai:

1. Open **Organization settings**.
2. Go to the Capabilities settings page, `https://claude.ai/admin-settings/capabilities`.
3. In the **Remote sessions** section, turn off **Scheduled tasks**.

One exception remains: scheduled tasks that belong to Claude in Slack can keep running after the setting is off.